In a text adventure game built on Claude Haiku 5.5, the player's abilities change as the story moves. The developer currently writes "you can no longer pick locks" into the user turn, though the tool itself remains available.

Mid-conversation tool changes, a Claude API beta, state the change formally. Both operations are content blocks, `tool_addition` and `tool_removal`, placed inside a `{"role": "system", ...}` message that is appended to `messages[]`. In Python, each message looks like this:

```python
{"role": "system", "content": [
    {"type": "tool_removal", "tool": {"type": "tool_reference", "name": "pick_lock"}},
]}

{"role": "system", "content": [
    {"type": "tool_addition", "tool": {"type": "tool_reference", "name": "cast_spell"}},
]}
```

A removal message must sit immediately before an assistant message or be last in `messages`. A tool added by reference must already be declared in `tools[]`. The request needs the beta header `inline-tools-2026-09-15` or `mid-conversation-tool-changes-2026-07-01`, and the cached prefix survives the change.